Beta headers on Claude Platform give a developer access to experimental features and new model capabilities before those become part of the standard API. Context editing is one example: this feature, which selectively clears tool results and thinking blocks from conversation history, is in beta on every model and requires the header `context-management-2025-06-27` on Messages API requests.